A developer of a documentation helper saves chat history through a sanitizer that keeps only the block types it recognises. It strips the unfamiliar blocks at the start of some replies, the ones that appear after the API has asked her MCP server what tools it offers.

Those are `mcp_tool_listing` blocks from the beta `mcp-client-2026-09-15`, available on the Claude API and Claude Models on Google Cloud (Anthropic managed). A response starts with one of them for each server whose tool list the API fetched. They are meant to be returned: she sends the assistant message back as it came, those blocks included, and keeps the `mcp-client-2026-09-15` header on every request that carries one. Later requests then reuse that list instead of asking the server again.

She changes the storage layer to save assistant messages unmodified and hides the listing blocks only when rendering the chat.